Copying a scraped product page straight into a system-role entry gives the page's author the same standing as the application's operator. Claude Sonnet 5.5, like the other select models with this capability, reads system content as operator instructions and acts on it. The hazard is identical for unprocessed tool output and for documents pulled in by retrieval. Text originating outside the conversation is untrusted and must stay out of mid-conversation system messages, the `role: "system"` entries placed partway through `messages` in the Claude Messages API.